Pulling the exact words behind a finding means Claude has to work with conversations and with quotes. For conversations, the tools available are `read_conversations` and `show_conversations_preview`. For quotes, they are `find_quotes` and `get_quotes_status`. These four make up the conversation and quote tools of Rippit, the bulk data analysis plugin listed on the Claude marketplace.